Kwame's provisioning script loops over an old spreadsheet of workspaces and automated accounts at a consulting firm. Most rows succeed, but a few fail even though his OAuth token has the `org:admin` scope and the IDs are spelled correctly.

Archiving is one cause worth checking. The Claude API's beta Create Service Account Workspace Member endpoint, `POST /v1/organizations/workspaces/{workspace_id}/service_accounts`, has two rules about archived items. If the target workspace is archived, the endpoint returns HTTP 400. If the service account itself is archived, it cannot be added to a workspace and the request is rejected. Kwame goes through the failing rows and checks both sides of each pair, the `workspace_id` in the path and the `service_account_id` in the body. He then removes the rows with an archived workspace or an archived service account from the spreadsheet.